Microsoft Foundry provides Claude's PDF support for all models through the Messages API. A condition applies to `file_id` sources, which point to a PDF uploaded with the Files API instead of carrying the file's data in the request. On Microsoft Foundry, a `file_id` source needs a Hosted on Anthropic deployment.